`repository_read_only` and `repository_writable` are two HTTP 400 error codes of Update Bundle Repositories, the beta Claude API endpoint that replaces a Claude Tag Bundle's GitHub repository lists. `repository_read_only` means that an entry added to `repositories` would raise read-only access that the Bundle grants, while the request left `read_only_repositories` out. `repository_writable` means that an entry added to `read_only_repositories` names a repository the Bundle grants write access to, while the request left `repositories` out.